**Q: I've been reading how the sandbox-runtime repo builds its tlsTerminate test CA, and my guess is that the extra extension flags are there to get it past a strict OpenSSL check. Is that the reason?**

Yes. In anthropics/sandbox-runtime, the openssl command that generated the tlsTerminate test fixture CA, a test-only self-signed certificate authority, ends with three extension options:

```sh
  -addext 'basicConstraints=critical,CA:TRUE' \
  -addext 'keyUsage=critical,keyCertSign,cRLSign' \
  -addext 'subjectKeyIdentifier=hash'
```

According to the fixture's README, these `-addext` lines turn it into a v3 certificate carrying basicConstraints and a subject key identifier (SKI). That is what lets the `openssl verify -x509_strict` test in `mitm-leaf.test.ts` accept the certificate as an issuer. Passing that check matters only within the test suite, since this CA must never be trusted by anything.